A `subscriptions/listen` subscription, the long-lived notification stream of the Model Context Protocol (MCP) specification version 2026-07-28, can end without the client cancelling it. One way is server teardown, for example during shutdown. The other is closure of the underlying transport, which covers an HTTP timeout, a TCP disconnect, or the exit of the stdio process. Client cancellation is the remaining way for a subscription to end.